Changes to the certificate authorities (CAs) of a Claude Enterprise MCP tunnel can come from someone who copied a credential. That person could revoke a CA you depend on, or add one of their own that outlasts the revocation of the credential used to add it. The credential that permits both actions, up to the moment an Owner revokes it, is the setup token.